While drawing a data-flow diagram for a travel-booking agent built on Claude, a developer reaches a box labeled "safety records" and can't say what goes in it or where the arrow ends. The agent's corporate client wants to choose who keeps those records.

Enterprise Frontier Safeguards (EFS), which a vendor can offer to eligible customers in beta, fills in both parts. The contents are called Sealed Safety Data: encrypted copies of the customer's prompts and responses. Related metadata travels along with it. The destination is a bucket, and its holder is either the vendor or the customer. On the diagram, the arrow therefore ends at the vendor's bucket or at the client's, depending on the arrangement, and the box holds encrypted prompts and responses plus their related metadata.